Nadia answers help desk tickets for a software team. A Windows user without Git Bash pastes an error from Claude Code that doesn't match the wording Nadia sees on her own up-to-date machine:

```text
blocking because Git Bash wasn't found and this hook doesn't set "shell" to "powershell", so only exit code 0 or 2 counts as its verdict.
```

That is how the message read before Claude Code v2.1.309. From v2.1.309 on, it reads:

```text
blocking because Git Bash wasn't found, so only exit code 0 or 2 counts as this hook's verdict.
```

The error reports that a command hook, a handler Claude Code runs automatically, failed or timed out on `PreToolUse`, `PermissionRequest`, or `PreSkillShellCommand` and blocked the action. Nadia notes that the user runs a version older than v2.1.309 and asks for the debug log to find out why the hook failed.